**Scaffolding Through the Inquiry: Below-Level Science Supports**

Anthropic's `k12-lesson-differentiation` skill, published in the GitHub repository anthropics/k12-teacher-skills, adapts an existing lesson into below-, at- and above-level versions. For science lessons it loads a reference file whose rule R4 governs supports for below-level students. The stated goal is to preserve productive struggle through sensemaking rather than eliminate it. A scaffold should carry a student through the inquiry, not around it, and below-level students are never routed away from the investigation.

R4 names six ways that goal can fail. A lesson may pre-tell the explanation before students investigate. It may remove the investigation, handing below-level students a reading or video while classmates investigate. It may simplify the phenomenon, although all tiers are meant to observe the same one. It may teach keyword strategies, such as "Look for the word 'heat' — that means energy transfer." It may set up support stations that reveal answers. Finally, it may offer literacy-only scaffolding as a substitute for scaffolding of science practice.

Several of the accepted scaffolds supply structure while leaving the thinking to the student. A partial model template is a structured diagram that students populate, as opposed to a completed diagram that they label. A guided data table arrives with column headers and units pre-filled; students fill in observations, not the interpretation. A structured observation sheet gives explicit prompts: "Draw what you see. Label any changes. Circle anything unexpected." Vocabulary support takes the form of a word bank or brief glossary at the top of the task, at header level, and includes everyday-language definitions.